**A reaction but no sign of work**

Seeing Claude's emoji on a message with nothing at the bottom of the thread can look like the request was dropped, but it was received. Claude Tag is at that moment still deciding, or it is writing a direct answer in the thread. Only when it begins a working session, for a request needing investigation, tools, or a longer exchange, does the working indicator with its **Stop** button show up at the bottom of the thread.